To make an offer letter feel warm, Anthropic's `human-resources` plugin suggests mentioning something that came up during the candidate's interview process. The plugin, found in the `anthropics/knowledge-work-plugins` GitHub repository, files this advice under the heading "Personalize". It is one of the tips given in the `/draft-offer` skill, which drafts complete offer letters for new hires.